# Worked example: what Claude Code's MCP approval dialog writes to disk

Suppose you clone a repository whose `.mcp.json` file defines three MCP (Model Context Protocol) servers: `memory`, `github` and `filesystem`. None of your settings files mention `enableAllProjectMcpServers`, so it has its default, unset value. You start Claude Code in an interactive terminal session, and it asks you to approve each pending server. A `false` value would produce the same prompts. Some other kinds of session connect a pending server without asking, so the dialog is not a checkpoint that every session passes through.

**You approve `memory` and `github`.** Claude Code records these choices under `enabledMcpjsonServers` in `.claude/settings.local.json`, the project's local settings file.

**You reject `filesystem`.** Claude Code writes `disabledMcpjsonServers` to the same file, and the server's status shows as rejected.

The file now contains these two keys:

```json
{
  "enabledMcpjsonServers": ["memory", "github"],
  "disabledMcpjsonServers": ["filesystem"]
}
```

**Had you chosen to approve all servers instead,** Claude Code would have written a different key to `.claude/settings.local.json`:

```json
{
  "enableAllProjectMcpServers": true
}
```

That value approves every server in project `.mcp.json` files without a prompt. The exception is a server named in `disabledMcpjsonServers`, which remains rejected.

Each dialog choice therefore maps to one key:

| Choice in the dialog | Key written to `.claude/settings.local.json` |
| :- | :- |
| Approve a server | `enabledMcpjsonServers` |
| Reject a server | `disabledMcpjsonServers` |
| Approve all servers | `enableAllProjectMcpServers` |